**Feeding a live socket to an agent without a relay script**

A warehouse software team publishes scanner alerts over a WebSocket. Their developer, Ines, wrote a small relay that copies each message into a file so her Python agent can reread it periodically.

She can drop the relay. The `Monitor` tool in the Claude Agent SDK for Python has a `ws` input that opens the WebSocket itself and delivers one event to Claude per text frame. Its shape is `{"url": str, "protocols": list[str] | None}`: a URL string plus an optional list of protocol strings.

```python
{
    "ws": {"url": "wss://alerts.example.com/scanners", "protocols": None},
    "description": "Scanner alerts",
}
```

Two conditions apply. The `ws` source works only with Claude Code v2.1.195 or later, so Ines checks that version first. It also excludes `command`, Monitor's shell-script source, since a call provides exactly one of the two.